Lucía manages a mixed fleet of Macs and Windows PCs for a hotel group. She has an Amazon Bedrock API key and assumes that she must write each platform's settings file by hand.

Claude Desktop on 3P (third-party inference) exports those files. For Amazon Bedrock Mantle, Bedrock's Anthropic-native API surface, she works on an evaluation device:

1. Open **Developer > Configure Third-Party Inference…**.
2. In the **Connection** section, set **Inference provider** to **Bedrock Mantle**.
3. Fill in the connection fields in the credentials card.
4. Under **Models**, add at least one **Model list** entry, which is required because Mantle offers no model discovery.
5. Click **Export** to produce a `.mobileconfig` file (macOS) or a `.reg` file (Windows).

Lucía then deploys the exported file with MDM, her device management system.